Generating images or videos with QuickDesign from Claude Code needs the `quickdesign` binary on PATH, and that binary comes only from `npm install -g @quickdesign/cli`, even for people who choose the plugin route. The README explains that leaving out node binaries keeps plugin distribution lean. The plugin itself, `quickdesign@quickdesign`, is added within Claude Code by running `/plugin marketplace add ottasilver/quickdesign-cli` followed by `/plugin install quickdesign@quickdesign`.